**Writing catch blocks around my first Claude integration in .NET. Is there one base type that covers everything the library throws, and which specific ones are worth knowing?**

`AnthropicException` is the common base: all exceptions of the Anthropic C# SDK extend it. Three of its subtypes map to distinct situations:

- `AnthropicApiException` means the Claude API answered with an error response.
- `AnthropicIOException` means the SDK was unable to connect to the API.
- `AnthropicInvalidDataException` means your code accessed a response property whose value doesn't match the expected type.

Timing matters for the third one. By default, the SDK doesn't throw when such a mismatched response arrives, which is rare. The exception appears only when you directly access the property, so a `try` block that wraps nothing but `client.Messages.Create` would not see it.